# Decision guide: should you use the openshell-policy ops container?

The openshell-policy quickstart, part of Anthropic's claude-quickstarts repository, holds Claude Managed Agents sandboxes on NVIDIA OpenShell to a signed network ceiling. When its OpenShell gateway runs in Docker, an ops container can run the OpenShell CLI, the prover, `ant` and the quickstart's agentpolicy tooling through `scripts/ops <command>`. These questions settle how and whether to use it.

**Are you on a Mac?** Use it. The gateway lives on Docker Desktop's Linux VM network, which nothing on the Mac itself can reach.

**Are you on Linux?** It is optional, since the host shares the gateway's network. With the OpenShell CLI and prover installed on the host, run the `make` targets unchanged and set `XDG_CONFIG_HOME=$PWD/state/openshell/config`. That lets the CLI and agentpolicy locate the gateway registered by `make gateway-up`.

**Is this production?** Then the ops container is the wrong tool. It runs as root, which `protect_signers: true` refuses, and it is meant for a laptop.

**Does a command call the API with your own credentials?** If so, it needs your `ant auth login` profile in the container, and `OPS_ANT_PROFILE=1` mounts it read-only:

```sh
OPS_ANT_PROFILE=1 scripts/ops make reviewer
OPS_ANT_PROFILE=1 scripts/ops make demo
```

**Is the command the dispatcher?** Never set `OPS_ANT_PROFILE` for it. The dispatcher works with the environment key and nothing else:

```sh
scripts/ops make dispatcher
```

**Do you plan to adapt the code?** The quickstart is under the MIT license, like the rest of the repository. The NVIDIA OpenShell material it includes remains under the Apache License 2.0, as its `NOTICE` file records.